**Q: Why do people who joined months ago still turn up when I list invites through the Claude Admin API? And how do I get rid of one entry?**

That's the list working as designed. `client.organization.invites.list` in the Python SDK returns pending, accepted and expired invites together. Each one has an `id`, an `email` and a `status`, so read `status` to tell them apart:

```python
client = anthropic.Anthropic()

for invite in client.organization.invites.list(limit=10):
    print(f"{invite.id}: {invite.email} ({invite.status})")
```

To delete an invite, pass its `invite_...` ID, not the email address:

```python
deleted_invite = client.organization.invites.delete("invite_015gWxHNr6h6TdRPZTmuCGnn")

print(f"id: {deleted_invite.id}")
```

The `for` loop walks through all pages by itself, and `limit=10` sets only the page size. Claude Enterprise organizations use the User management samples for invites.